`context-1m-2025-08-07` is a beta identifier that was added to the Anthropic C# SDK in version 0.1.0, released on 2025-10-27. In that same release, 1-hour TTL Cache Control became generally available, where TTL stands for time to live. The two items differed in status: the one-hour cache lifetime reached general availability, while `context-1m-2025-08-07` was added as a beta.